For saved memory to be useful in Claude Code, it has to be placed in Claude's context when new work begins. That placement can happen without the user doing anything: on session start, the memory that is relevant is injected automatically. The Claude marketplace plugin that performs this step, drawing on its logs of earlier sessions, is named Remember.